**Q: I assume launch-your-agent only makes sense for chores I repeat every week, since it can schedule things. My idea is a feature for my product's users. Wrong fit?**

It fits. Recurrence is not a requirement in the launch-your-agent skill's interview; whether a job recurs only decides the cadence question later, in Q5.

Q1 asks, "Tell me about yourself and what you'd like to build." Claude listens for two things: real judgment-and-tool work in the job, and inputs you can actually provide. Your answer maps to the Claude Managed Agents agent's `name`, the core of its `system` prompt, and an archetype. The four archetypes are ops chore, research-analyst, product probe and customer-facing worker.